**Five questions a local connector must answer about data**

How data is collected, how it is used and stored, how it is shared with third parties, how it is retained, and whom to contact are the five subjects Anthropic expects from the author of a local MCP server distributed through the Claude Connectors Directory. Skipping any of them gets the submission rejected immediately. The document that has to address all five is the local connector's privacy policy.